# Postmortem: a marketplace validation job that failed three ways

This illustrative postmortem covers a job in a Claude Enterprise organization that used the Plugins API to check candidate branches of a plugin marketplace, a Git repository whose `marketplace.json` declares a set of plugins. The job called `POST /v1/organizations/plugin_marketplaces/validate_repository`, which reports what a synchronization of a public GitHub repository would do. The Plugins API needs an Enterprise Admin API key. It is unavailable to Claude Platform (Claude Console) organizations and to organizations with HIPAA readiness enabled.

**Failure 1: the wrong key.** The job was first given a key holding only `read:org_audit`. That scope cannot call the validation endpoints, and neither can `read:compliance_org_data` alone. The team assumed a `POST` would demand write access, but `read:plugins` is enough, and `write:plugins` also works.

**Failure 2: too fast and too impatient.** The job sent fourteen validations in one minute with a 60-second client timeout. An organization gets 10 validations a minute, shared between `validate_repository` and its upload counterpart, `POST /v1/organizations/plugin_marketplaces/validate_archive`, and every validation additionally counts as a read. One validation may run as long as 120 seconds, so the timeout was raised well past 120 seconds. A validation that overruns reports `manifest_error_code: "marketplace_validate_deadline_exceeded"`.

**Failure 3: false passes.** The job marked a branch as good whenever the HTTP request succeeded. Content problems arrive inside the report rather than as HTTP errors, and a repository or archive that cannot be read at all still yields a successful request with `valid: false`. The job now passes a branch only when `valid` is `true`.

**Impact.** No cleanup was needed. Neither validation endpoint connects a marketplace or stores content. The team also found no history of the runs on the Activity Feed, because validations record nothing there, so the job now keeps its own log.